**Optional headers when deleting a memory store on Amazon Bedrock**

A request that deletes a memory store through the Claude API on Amazon Bedrock can carry a version string and a list of beta values, and neither one is marked as required. The string goes in the `anthropic-version` header. The list, typed as an array of `AnthropicBeta`, goes in the `anthropic-beta` header. These are the headers accepted by the beta Delete a Memory Store endpoint, `DELETE /anthropic/v1/memory_stores/{memory_store_id}`, whose deletions can't be undone.